The Access from table on the Claude Tag Datadog connector's page is where its route restrictions are edited. Go to Organization settings > Claude Tag > Claude's connectors, click the Datadog connector, open the menu on the credential's row in the Access from table, and click Edit. From there the connector can be narrowed further, for example to `GET` requests only, or another Datadog route can be allowed.